At least 30 days, on a rolling basis, is the logging window Anthropic recommends for Claude Platform on AWS activity. That history helps with investigating problems and seeing how usage behaves. Enabling logs opens your content to neither Anthropic nor AWS past what billing and running the service require. The logging service, set up within your AWS account, is AWS CloudTrail.